`anthropic.com/role=server` is the label that selects the server deployment of self-hosted Claude Managed Agents in the `cma-server` namespace on Kubernetes. Once `helm upgrade` has applied a settings change, use the label to restart the servers and then to check the outcome:

```bash
kubectl -n cma-server rollout restart deployment -l anthropic.com/role=server
kubectl -n cma-server rollout status deployment -l anthropic.com/role=server --timeout=5m
```

A failed rollout needs an immediate fix. When the new servers can't start, the old servers hold on to the previous settings, but that lasts only until they restart.